An unfinished attempt to link a cloud account exists nowhere but the browser where you started it, so in the Verification Portal for Claude Platform, other admins see the account as not linked until verification passes. You can tell an account is in this condition from its status on the **Linked accounts** page. If it reads **Verification failed**, click **Retry verification**; if it reads **Waiting for verification**, click **Continue verification**. Neither status counts as linked.